A developer maintaining an expense-report agent adds a cleanup step that strips old screen captures from the conversation. The next request to the Claude API comes back with a 400 error.

His agent uses the computer use tool on a model with preserved thinking. On such a model, taking a screenshot out of the history invalidates every thinking block that already follows it. A request that still contains those blocks can be answered with a 400.

The preferred remedy is to stop pruning and shorten the history with on-demand compaction, which is in beta. If compaction isn't an option for him, he should remove several screenshots at a time and also drop the thinking blocks that became invalid. On a model with preserved thinking, Claude then carries on without that earlier reasoning, which can cost more output tokens.